Working with data stored in Microsoft Dataverse from an AI assistant covers five kinds of operation: querying it, creating it, updating it, deleting it, and searching it. For someone who wants Claude or another AI assistant to do those things, the claude.com marketplace lists a connector that links the assistant to Dataverse for exactly that purpose. Its listing appears under the name Microsoft Dataverse.